Choosing an Amazon Bedrock project in the Anthropic Terraform provider means supplying a `proj_...` ID or the word `default` in a block with `platform = "bedrock"`. Leaving the value out selects `default`, so writing it explicitly or deleting that line has no effect. The provider never confirms that the project is real. The argument that carries the project ID is `workspace_id`.

```terraform
provider "anthropic" {
  platform       = "bedrock"
  aws_region     = "us-east-1"
  aws_account_id = "123456789012"
  workspace_id   = "default"
}
```